**Where can domain restrictions for web fetch be set?**

*I thought site restrictions for Claude's web fetch tool existed only as request parameters. A colleague says there's a Console setting too. Who's right?*

Your colleague is: restrictions exist at two levels. For the organization, an admin can list allowed or blocked domains on the Capabilities page of the Claude Console, as long as web fetch is turned on. For an individual Messages API request, the tool definition takes either `allowed_domains`, which limits fetching to the listed domains, or `blocked_domains`, which names domains never to fetch from:

```json
{
  "type": "web_fetch_20250910",
  "name": "web_fetch",
  "blocked_domains": ["private.example.com"]
}
```

Choose one of the two fields per tool definition, since `allowed_domains` and `blocked_domains` cannot be combined.